A grant-search tool works through huge listing pages, and its token use is climbing because each step begins with a picture of the page. Most steps only need to find a link or a filter button.

The browser use tool on the Claude API (`browser_toolset_20260801`) has a leaner observation in `read_page`, which returns the page's accessibility tree. A tree read of a typical page often costs fewer input tokens than a screenshot, and it gives Claude element references such as `[ref_2]` that it can act on immediately.

On large pages the read can be scoped. Calling `read_page` with `filter: "interactive"`, or with the `ref` of a container element, returns a focused subtree. The developer supports both in the executor and prompts Claude to read the tree before taking a screenshot. Screenshots remain the right observation when visual layout, images, or rendering state matter.